**If I remove a channel from Claude Tag, do the Bundles attached to it get destroyed?**

No. Only the Bundle attachments go, meaning the links between the channel and its Bundles. The Bundles themselves and their contents are left intact.

On the configuration side, the removal deletes two things. The first is what's stored for the channel: its settings plus those Bundle attachments. The second is easier to overlook, because it's configuration that the Claude Tag API never shows you, such as the channel's own lists of plugins, skills, and channel managers. An API response therefore isn't a complete picture of what you're about to lose. The Claude Tag API is in beta and restricted to Claude Enterprise organizations.